**Letting a laundromat chat check free machines**

Customers of a laundromat chain ask its chat whether a dryer is free, and the backend already has code that knows. On the Claude API, that code is exposed as a user-defined client tool, listed in the top-level `tools` parameter of the request. The definition has three core fields: `name`, `description` (plain text) and `input_schema` (a JSON Schema object). A fourth field, the `input_examples` array, is optional.

```json
{
  "name": "get_free_dryers",
  "description": "Returns the number of dryers free right now at one branch. Use it when a customer asks about dryer availability. It does not report washers or prices.",
  "input_schema": {
    "type": "object",
    "properties": {
      "branch": {"type": "string", "description": "Branch name, e.g. Elm Street"}
    },
    "required": ["branch"]
  }
}
```

The first draft was called `dryers.free now`, which breaks the naming rule. A `name` must match `^[a-zA-Z0-9_-]{1,128}$`: letters, digits, underscores and hyphens only, no dots or spaces, and 128 characters at most.